**Fields of a `channels` entry in a Claude Code plugin**

Each entry in the `channels` array of a plugin manifest describes a message channel and is a strict object bound to one of the plugin's MCP servers. It has three fields:

- `server` (required): the key of the MCP server in this plugin's `mcpServers`.
- `displayName` (optional): the name shown in the configuration dialog title. It defaults to the server name.
- `userConfig` (optional): options to prompt for, in the same shape as the top-level `userConfig`. Saved values substitute into `${user_config.KEY}` references in the server's `env`.